**Repeated gateway sign-ins after customizing scopes in Claude Desktop on 3P**

If users of Claude Desktop on third-party (3P) must sign in again whenever their token expires, check whether a custom scope list omits `offline_access`. The unset default for browser sign-in, `openid profile email offline_access`, includes it, but in ID-token mode the app leaves an administrator's own list as written. The fix is to add `offline_access` to the space-separated `scopes` attribute of `inferenceGatewayOidc`, a deprecated object that still works.